**Rockhopper: Questions and Answers**

*What is Rockhopper, and where is it listed?*
Rockhopper appears in the Claude marketplace on claude.com. Its own one-line description reads "the audit trail and governance layer for every file your team and your AI touch." Rockhopper MCP is the connection between a team's governed files and an AI assistant.

*How does an assistant locate a file through Rockhopper MCP?*
It searches the files enrolled in the user's Rockhopper workspace. The search can go by name, by comment text or by version notes.

*Can the user tell where an answer came from?*
Yes. The assistant can cite the particular version, change or comment on which it is drawing.

*What problem does Rockhopper say it solves?*
Rockhopper points to two familiar questions, "which version is final" and "who changed this number." Answering them has meant switching tabs, digging through folders and asking around to confirm what is current. The difference that Rockhopper claims is that the AI pulls the right version of a file, together with its full history, automatically.

*Does it distinguish human edits from AI edits?*
It does. For reviewing changes before sign-off, Rockhopper MCP shows exactly what changed between versions, down to the cell, and whether each edit came from a person or from an AI agent.

*Will Rockhopper change the contents of a spreadsheet?*
Rockhopper does not edit cell data or formulas directly. It works on files enrolled from Microsoft OneDrive, SharePoint or Google Drive.